To change Claude's effort after a conversation is under way on Amazon Bedrock (`bedrock-runtime`), use the InvokeModel API and include a `role: "system"` message that carries `output_config.effort`. First confirm that the chosen model supports this on `bedrock-runtime`, then send the beta `mid-conversation-output-config-2026-07-01` with the request; neither step is enough alone. The capability is named per-message effort, and it is in beta.